If Claude API requests start failing with a message that opens with `You have reached your specified API usage limits`, the organization has hit a spend limit it configured itself. When the opening is `You have reached your specified workspace API usage limits`, the limit belongs to a workspace. The text says when requests will work again, and an organization that cannot wait can raise or remove the limit. These responses carry status HTTP 400 and the error type `invalid_request_error`.